**Which of my four tools lets customers steer Claude?**

Before offering its business customers Enterprise Frontier Safeguards (EFS) on Claude Platform, a point-of-sale vendor has to sort four tools. Each offering that serves the vendor's own customers ("end customers") is classified separately as promptable or non-promptable. Promptable means open-ended instructions and open-ended output. Non-promptable means the product reliably limits instructions, output, or both.

- **Coding assistant:** promptable. People request anything and receive the code Claude writes.
- **Meeting recap:** non-promptable. The vendor writes the instructions, and people get a summary.
- **Shopping assistant:** non-promptable. Shoppers ask freely but see only the vendor's listings.
- **Fraud check:** non-promptable on both counts. A purchase comes back "approved" or "declined."

A limit counts only when the product enforces it. With EFS on Claude Platform, the coding assistant could serve only eligible end customers, while the fraud check could serve others too.